**Does risk detection work with `inference.provider: gateway`?**

*Our self-hosted Claude Managed Agents server has `inference.provider` set to `gateway`. The Risk detection page is in the console, so I take it we're supported?*

The page being visible doesn't mean the feature works. When `inference.provider` is `gateway`, the **Risk detection** page appears, but every check fails immediately. Risk detection is available in self-hosted Claude Managed Agents when the inference provider is one of these four:

- The Claude API
- Amazon Bedrock
- Claude Models on Google Cloud (Google managed)
- Microsoft Foundry

Google Cloud needs an organization policy entry, and Microsoft Foundry needs the model ID mapped if the deployment's name differs from it.